**A stream that stopped early with a refusal value**

Suppose a chat app shows Claude's reply incrementally, reading server-sent events from the Messages API as the text is generated. That delivery method is message streaming. If the reply finishes and its `stop_reason` reads `"refusal"`, streaming classifiers cut it off because it might violate policy. Claude Platform calls this outcome a streaming refusal.